After a merger, an IT help-desk agent has to continue its open tickets under the parent company's setup on Microsoft Foundry. The tickets began on Amazon Bedrock, and their histories include Claude's reasoning. An engineer proposes flattening each one into plain text before the move.

Flattening isn't the way. For preserved thinking, which decides what returned thinking blocks Claude can use, a move to another account or cloud platform works like a model switch: keep sending the full history. Blocks from some models, Claude Opus 5.6 among them, work only in the account that produced them or a linked one. Elsewhere the API drops them unbilled, and the drop doesn't fail the request.

One warning applies if the agent runs in Claude Code or on the Claude Agent SDK. There, a conversation from another organization can get a 403 error.